**Reading breakout room details in a Zoom Windows app**

To look up information about breakout rooms, see how users are assigned, or read names, an application on the Zoom Windows Meeting SDK relies on the role meant for reading. The Zoom plugin's breakout rooms guide in Anthropic's knowledge-work-plugins GitHub repository calls it the Data role. In C++ code that role appears as the interface `IBOData`.